**Projected token or STS on EKS: what's the actual trade-off?**

*Short version, please. EKS cluster, Claude API, Workload Identity Federation.*

You are trading setup effort against reach. The Kubernetes projected-token path has fewer configuration steps, but it functions only inside a pod. The AWS STS `GetWebIdentityToken` path takes more steps to configure and is the recommended one, because it works anywhere the workload has AWS credentials, which includes Lambda, EC2, and ECS as well as EKS. If every caller of the Claude API lives in an EKS pod, either path is open to you. If some callers run outside pods, only the STS path serves them all.